**Patch releases of self-hosted Claude Managed Agents**

A patch release of self-hosted Claude Managed Agents is one where only the third number of the version changes. It contains no migration, meaning no change to the database schema. For a patch upgrade you can therefore skip the backup, and you can skip the per-release "From" changes (the lists such as "From 0.18.0" of adjustments needed when leaving an older release). Kubernetes deployments can additionally leave their servers running.